# A pairing session on imports and types in the Anthropic Java SDK

Ren had pasted a Claude API call into an empty file, and the editor could resolve none of the class names.

```java
AnthropicClient client = AnthropicOkHttpClient.fromEnv();

MessageCreateParams params = MessageCreateParams.builder()
    .maxTokens(1024L)
    .addUserMessage("Hello, Claude")
    .model(Model.CLAUDE_OPUS_5_6)
    .build();

Message message = client.messages().create(params);
```

**Ren:** Are the two client classes in the same package?

**Dana:** No. `AnthropicClient`, the variable's type, is in `com.anthropic.client`. `AnthropicOkHttpClient`, which creates the client, is in `com.anthropic.client.okhttp`, and the `anthropic-java` artifact provides it.

**Ren:** What about the other three?

**Dana:** `Message`, `MessageCreateParams` and `Model` all come from `com.anthropic.models.messages`. That makes five imports across three packages.

**Ren:** Why is the request a chain of calls?

**Dana:** This SDK creates requests with builders. You set the token limit as a long, add the user's message, choose the model, and `build()` gives you the params object.

**Ren:** Does `create` wait for the answer?

**Dana:** This call is synchronous and returns the `Message`. The SDK supports asynchronous operations too.

**Ren:** How do I print the reply?

**Dana:** Loop over `message.content()`, which holds the content blocks:

```java
message.content().forEach(contentBlock ->
    contentBlock.text().ifPresent(textBlock -> System.out.println(textBlock.text())));
```

**Ren:** There are two `text()` calls in there.

**Dana:** They do different jobs. The first is on the content block and gives you a text block if there is one, which is why `ifPresent` follows it. The second is on the text block and returns the text to print.